The head of operations at a fund administrator wants an AI agent to help with the books. Her small technical team would rather adapt a ready starting point than design an agent from nothing, and they have not settled on where it should run.

Anthropic offers financial services agent templates for four kinds of work: pitch books, credit memos, KYC (know your customer) screening, and fund accounting. The fund accounting template matches her case.

Deployment is flexible because the templates come in more than one form. They are available as plugins in Claude and in Claude Code, Anthropic's coding agent that works in the terminal. They are also available as a cookbook for Claude Managed Agents. Her team can pick the plugin route or the cookbook route for the same line of work.